The `web_search_20260209` and `web_fetch_20260209` tools, and any later version of either, waive the separate charge for code execution in the Claude API request that contains them. Such a request pays standard token costs and nothing more for sandboxed code. The waiver covers the code behind dynamic filtering, where Claude filters web results before they enter the context window, and it equally covers code that Claude runs directly. When neither web tool is in the request, standard code execution pricing applies.